**Claude Code 2.1.287 compared by environment**

Several changes in Claude Code 2.1.287 apply only in a particular environment. The table sorts them by where they take effect.

| Environment | Change in 2.1.287 | Condition or limit |
|---|---|---|
| Windows | A startup warning about shell access | Appears when denying the Bash tool also turns off the PowerShell tool, so Claude has no shell tool |
| Windows | A faster Bash tool | Achieved by removing a subshell that ran before every command |
| Self-hosted runner on macOS and Linux | A built-in `gh api` | REST only; for sessions that use Anthropic-managed git on machines where the GitHub CLI is not installed |
| Bedrock, Vertex, Foundry and the Claude apps gateway | A 1M context window by default for Opus 4.7+ and Fable | No `[1m]` suffix; `CLAUDE_CODE_DISABLE_1M_CONTEXT=1` keeps 200K |
| VS Code extension | "Run in background" | Offered on a running command or sub-agent, to move it to the background and keep working |
| VS Code extension | The Claude in Chrome "Enabled by default" switch also connects the editor's own sessions | Those sessions still ask before browser actions |

The entries differ in kind. The warning, the built-in `gh api` and "Run in background" are additions, and the Bash speedup is an improvement to an existing tool. The context window and the Chrome switch are changes to existing behavior. A team running Opus 4.7+ or Fable through Vertex, for instance, gets the 1M window by default on this version unless it sets the variable that keeps 200K.